Can a C# developer keep a tool loop alive by pushing one more user message after Claude's response? With the beta tool runner in the Claude API's C# SDK, that depends on how the turn ended. Modified state does not force another request: the runner exits regardless unless the stop reason is `tool_use`, `pause_turn` or `compaction`. The rule to follow is to call the state-changing methods, `SetParams()` and `PushMessages()`, only on a turn whose `message.StopReason` equals `"tool_use"`.